Mei runs internal tooling for a retailer whose Claude organization has about 60 automation accounts. Her dashboard fetches them with one request and shows only 20, and she suspects some have gone missing.

The 20 she sees are the default page size. In the Claude API's beta organization API, `GET /v1/organizations/service_accounts` (List Service Accounts) takes an optional `limit` query parameter that sets the number of results per page. It defaults to 20 and accepts values from 1 to 100. With about 60 accounts, Mei can get them all in one call:

```bash
curl "https://api.anthropic.com/v1/organizations/service_accounts?limit=100" \
    -H 'anthropic-version: 2026-10-21' \
    -H "Authorization: Bearer $ORG_ADMIN_TOKEN"
```

Beyond 100 accounts she would need further pages, fetched with the response's `next_page` cursor. `$ORG_ADMIN_TOKEN` stands for an `org:admin`-scoped OAuth access token; Admin API keys are not accepted.